A successful (`200`) request for a project's tags in the Claude Admin API yields JSON like this:

```json
{"claude_project_id": "claude_project_id", "tags": {"foo": "string"}, "type": "project_tags"}
```

The body pairs an opaque project ID in `claude_project_id` with a string map in `tags`, and its `type` never varies from `project_tags`. This three-field shape, which the beta Get Project Tags endpoint sends to eligible Claude Enterprise organizations, is called `BetaProjectTags`.